"Build a custom bucket list" is a use case on Claude Academy. It is labeled as a personal example, is done in Claude, and takes about 15 minutes. The walkthrough shows how a goal system described in words becomes a working interactive tool that Claude builds in conversation. Nothing has to be uploaded and no external tools are needed, because the written description of the app is enough to begin.